**`eager_input_streaming: True` in a hand-written loop**

`"eager_input_streaming": True` belongs on every user-defined tool definition when Python code calls `client.messages.stream(...)` in its own tool loop. That manual pattern is meant for one situation only: the application does not use the Claude API's beta tool runner, yet needs per-token streaming with tools. The setting also disables server validation of the input, so the application validates before executing.

```python
tools = [{
    "name": "write_file",
    "description": "Write text to a file at the given path",
    "eager_input_streaming": True,
    "input_schema": {
        "type": "object",
        "properties": {"path": {"type": "string"}, "contents": {"type": "string"}},
        "required": ["path", "contents"],
    },
}]
```